**`service_accounts.workspaces.add`: the step after the federation rule**

`client.beta.organization.service_accounts.workspaces.add` finishes a workload identity federation setup in the Claude Admin API. A rule alone does not enable token exchange, which also needs the rule's target service account to be in the rule's workspace. The Python call takes the service account's ID (`sa.id`), the workspace ID and a workspace role, and it needs an `org:admin` OAuth token. Skip it when the rule uses the Default Workspace, where the service account is already present.

```python
client.beta.organization.service_accounts.workspaces.add(
    sa.id, workspace_id="wrkspc_...", workspace_role="workspace_developer"
)
```